**Q: Our 3P devices have a bootstrap URL plus their own inference connection. If the bootstrap server goes down, Claude Desktop just uses the device's connection, right?**

Don't count on that. Claude Desktop v20.24353.0 (2027-01-05) changed third-party (3P) devices that set both a bootstrap URL and their own inference connection. Once your server has named a different connection, sessions and scheduled tasks can't start after a launch of the app until the server sends a valid connection.

So a device in that state that launches Claude Desktop while the server is unreachable can't start sessions or scheduled tasks, even though it has a connection of its own. Keep the server reachable.